The founder of a small studio, Beatriz, holds the Owner role in her organization. She wants any summary that mentions board meeting notes to pause for a second look before Claude posts it to Slack from someone's inbox, and she isn't sure the built-in screening would catch that topic.

Claude Tag lets her extend it. At `claude.ai/admin-settings/claude-tag`, the **Personal connectors** tab under **Claude's access** has a section called **Sensitive information requiring review**. It shows examples of what the sensitive-content check looks for in results from personal connectors, the tools on members' own claude.ai accounts. Under **Additional topics**, an Owner can add topics of their own, for example "Board meeting notes are confidential". Claude then holds results that touch those topics so the requester can review them first. The check remains a screen rather than a guarantee.